**Ending the Monday recap**

Every Monday, a warehouse operations lead named Tomás pastes the same background into his team's Slack channel before asking Claude for anything: the preferred report format, last month's decisions and what was discussed earlier.

Claude Tag keeps memory by channel, and that memory accumulates in three ways that cover his recap. First, a user can tell Claude to remember something, for example "remember for this channel: reports go out as tables", and Claude saves the instruction. Second, Claude saves facts on its own while working, such as decisions the channel made. Third, Claude can read past sessions: asked to look back, it lists earlier sessions in the channel and reads their transcripts.

Tomás should state the report format explicitly, because Claude decides what to save on its own. For old discussions he should name a timeframe or topic, since Claude Tag can't full-text search across sessions.